**Cleaning up clusters after an MCP tunnel token is revoked**

A cluster that got a new Secret during a Claude Enterprise MCP tunnel connect token replacement still holds the previous Secret. Removing it is the final step, done once an Owner has revoked the old connect token in claude.ai. Go through every cluster where you created a new Secret and delete the old one. To know which Secret that is, use the name you noted during the switch, taken from `tunnel.connectTokenSecret` in your Helm values.